**Decision guide: which RBAC grants does your cma-dispatcher install need?**

`cma-dispatcher` hands Claude Managed Agents (CMA) sessions to sandbox pods through Kubernetes Agent Sandbox. Its permissions depend on the `-claim-mode` flag, which picks how a session gets its Sandbox and how the pod proves who it is.

**Is the cluster using the GKE add-on?** The add-on serves SandboxClaims, but its admission policy bans every kubelet-issued credential in a sandbox pod, so it needs the direct path (`direct`). There the dispatcher creates each Sandbox itself and the pod presents a per-sandbox nonce stored in a Secret. The direct path needs:

- `sandboxes`: create, get, list, watch, patch, delete
- `sandboxtemplates`: get
- `secrets`: create

It has no use for SandboxClaim access, warm-pool access or TokenReview, and its preflight RBAC check drops the TokenReview test.

**Are you on the claim path (`sandbox_claim`)?** This path, available on `v1beta1` alone, has the dispatcher create a SandboxClaim and check the pod's projected service-account token with a TokenReview. A namespaced Role is not the whole requirement here. You also need a ClusterRoleBinding to `system:auth-delegator`, which is what permits the TokenReview.

**Are you installing from the chart?** The chart's Role contains the claim path's grants. One setting extends it with the direct path's:

```yaml
platform: gke
```

No other value adds them. As a result, upstream installs never hold verbs they leave unused, such as `create` on `secrets`.